Strict type checking is mandatory on a bus-timetable service's Python codebase, and its developer isn't sure how to annotate a list that mixes custom tools with Claude's `wait` tool. Anthropic's async tool loop example, which calls the Claude Messages API directly to run slow tools in the background, imports four classes from `anthropic.types`:

```python
from anthropic.types import (
    ContentBlock,
    MessageParam,
    ToolResultBlockParam,
    ToolUnionParam,
)
```

`ToolUnionParam` answers the question: the example declares `tools: list[ToolUnionParam]`, and that one list holds the custom tools together with the `wait_20261101` entry. `ToolResultBlockParam` types each `tool_result` that the loop builds, whether running, failed or successful. `MessageParam` types the conversation history, as in `messages: list[MessageParam]`, and `ContentBlock` types the content of Claude's responses. The example calls for the latest version of the Python SDK.